To judge how prompt caching is working in a Claude API application, a cost reviewer needs both the setup in the code and the observed numbers. The setup question is whether caching breakpoints exist in the requests, and these are marked with `cache_control`. The observed numbers are tokens read from and written to the cache, reported as `cache_read_input_tokens` and `cache_creation_input_tokens`.